Staff at a shipping-law firm use Claude daily in a Claude Enterprise organization, yet a developer's report, narrowed to one API key and one model, finds nothing.

Two mistakes empty a filter in Claude Platform's Usage and Cost Analytics API (beta). The first is a misspelled model name in `models[]`, which matches nothing and returns no error. The second is filtering on a dimension that doesn't apply to the organization. `api_key_id` applies only to Claude Console organizations, so the firm's `api_key_ids[]` filter can't match. Conversely, `slack_channel_id` applies only to Claude Enterprise.

To diagnose, drop the filters and group by the dimension instead: an inapplicable one is `null` on every row. The exceptions, which return an error, are `rbac_group_id`, `organization_id`, `claude_project_id`, project tags, and chat and session tags. Keep the `anthropic-beta: analytics-usage-cost-2026-08-24` header on each request.